**A short glossary for reading Claude model specifications, illustrated with Claude Mythos 5**

**Adaptive thinking.** A mode in which a Claude model decides for itself how much to think. The developer steers that decision with the effort parameter.

**Extended thinking.** The manual mode found on earlier Claude models, controlled through `budget_tokens`. It is a different mechanism from adaptive thinking.

**Reliable knowledge cutoff.** The date through which a model's knowledge is most extensive and reliable. For Claude Mythos 5 this is January 2026. Its training data cutoff, listed separately, is also January 2026.

**Tokenizer.** The component that determines how much text fits in a given number of tokens. The current Claude tokenizer arrived with Claude Opus 4.7, and on it 1M tokens corresponds to roughly 555k words or 2.5M Unicode characters. Models before Claude Opus 4.7 fit about 750k words into 1M tokens. The figure given for 200k tokens is roughly 150k words.

**MTok.** One million tokens, the unit in which prices are quoted.

**Cache write.** Storing prompt content through prompt caching. Claude Mythos 5 charges $12.50 / MTok for a 5-minute write and $20 / MTok for a 1-hour write.

**Cache read.** Reusing cached prompt content. No single rate covers every model. On Claude Mythos 5 a read costs $1 / MTok, or 10% of the base input price. The share is 2.5% on Claude Fable 5.2, Claude Mythos 5.2, Claude Fable 5.1 and Claude Mythos 5.1. It is 5% on Claude Opus 5.6, Claude Opus 5.5, Claude Sonnet 5.6 and Claude Sonnet 5.5. Other models use 10%.